**Seeing the traffic between an MCP App view and Claude**

When Claude doesn't use a tool that your MCP App registered in its view (the app's rendered UI), the messages exchanged between the view and Claude can reveal the problem, such as an error response to `tools/list`. Open developer tools to read them. Chrome displays them only at the **Verbose** level, so check that level if the console looks empty. That level is needed because the MCP Apps SDK writes these protocol messages with `console.debug`.